A junior engineer at a language school has registered a Zoom app and cannot find the two values that let his code sign meeting requests. The Meeting SDK reference in the Zoom plugin (from Anthropic's knowledge-work-plugins repository) names them and marks both as required. `ZOOM_SDK_KEY` is the Meeting SDK signature issuer identity, and `ZOOM_SDK_SECRET` is the signature generation secret. One tells who issued the signature, and the other is used to produce it.

Both values sit on the same screen. He follows this path:

```
Zoom Marketplace -> Meeting SDK app -> App Credentials
```

From there he copies the key and the secret into his `.env` file. Unlike the meeting number, passcode, role or host token, neither of these depends on the flow; a Meeting SDK app needs them every time.